**What the quickstart MCP server can become**

The server from Anthropic's quickstart "Build your first MCP server for Claude" is a small JavaScript program with one `roll_dice` tool that runs on the developer's machine. An MCP server is a program that gives Claude tools to call. Once this one works, it is ready to be taken in three directions: the developer can grow it into their own product's tools, wrap it in a plugin, or host it for people on claude.ai.